Two sets of links clutter the onboarding slides of a coding bootcamp that teaches students to build chatbots with the Claude API. Some point to docs.claude.com and others to platform.claude.com/docs, and students keep asking which site they should trust.

The address to teach is platform.claude.com/docs. Anthropic launched a new documentation platform there on November 19, 2025, placing the documentation side by side with the Claude Console to give developers one unified experience. The previous docs site, docs.claude.com, was set to redirect to the new location, so the two sets of links were meant to lead to the same place. The instructor can rewrite every slide to use platform.claude.com/docs, and students then read about the API on the same site that hosts the Claude Console.